**Gateway errors `Extra inputs are not permitted` and `Unexpected value(s)`**

A proxy gateway in front of Claude Code may refuse requests with `Extra inputs are not permitted`, or with `Unexpected value(s)` for the `anthropic-beta` header. The remedy is to stop sending pre-release `anthropic-beta` headers along with their paired body fields and beta tool-schema fields, of which `eager_input_streaming` and `defer_loading` are examples. Claude Code does this when the environment variable `CLAUDE_CODE_DISABLE_EXPERIMENTAL_BETAS` is `1`. The trade-off is that some capabilities go away, including MCP tool search.

```json
{
  "env": {
    "CLAUDE_CODE_DISABLE_EXPERIMENTAL_BETAS": "1"
  }
}
```